**`Run claude --resume <id> — the background service lacks this terminal's key or token`**

Claude Code displays this message when its background service does not have the key or token that the current terminal has. The first half of the text is the instruction: resume the session with the `--resume` flag, putting the session's ID where `<id>` appears.

```bash
claude --resume <id>
```